**Slightly odd question: can I get Claude to help plan its own rollout at our nonprofit? What would I even type?**

Yes. Using Claude itself to facilitate planning is a recommended tip for the Activation phase (first users and early wins) of a Claude for nonprofits rollout. Try a prompt like this one:

```
Help me design a 30-day pilot plan for introducing Claude to our fundraising team. Include milestones, success metrics, and potential challenges.
```

The prompt names a time frame, a team and three things that the plan should contain. To use it for a different pilot group, replace "fundraising team" with the team you have in mind.